**Relinking rules for `authentication_error`**

A 401 `authentication_error` on a customer's access token isn't by itself a reason to repeat the linking flow in Claude Platform linked billing (beta). Linking the customer again is called for only when one of these is true:

- Their user profile shows as **Unlinked**.
- You hold no refresh token for them.
- Refreshing returns `invalid_grant`.

In any other case, use the customer's newest access token or refresh the OAuth tokens.